**How does traffic actually reach a customer's bucket, and who looks at what gets flagged?**

First week working with Enterprise Frontier Safeguards (EFS). Our customer has a bucket ready. I assumed I would point our existing shared workspace at it and that my team would keep handling the reviews.

**Answer:** Both parts work differently. You send that customer's traffic through a workspace that you link to them alone, so a workspace shared with other customers doesn't fit. Their bucket is attached to that linked workspace, along with their key if they have one, since the key is optional. Review moves as well: the customer's team reviews their Safety Cases, which sit in the bucket and show part of the text of prompts and responses.